**The default model change of June 30, 2026**

A native context window of 1M tokens and a promotional price of $2/$10 per Mtok (million tokens), running through August 31, accompanied the new default model that Claude Code received on June 30, 2026. Users had to update to version 2.1.197 to get it. The model was Claude Sonnet 5.